**I'm joining an in-house legal team soon and wondering where GDPR shows up day to day. Does Anthropic's legal plugin spell that out anywhere?**

It does. The `compliance-check` skill in Anthropic's Legal Productivity Plugin lists five common in-house legal touchpoints for the GDPR (General Data Protection Regulation):

- Reviewing vendor DPAs (Data Processing Agreements or Addenda) for GDPR compliance
- Advising product teams on privacy by design requirements
- Responding to supervisory authority inquiries
- Managing cross-border data transfer mechanisms
- Reviewing consent mechanisms and privacy notices

The list sits in the skill's privacy regulation overview, in the anthropics/knowledge-work-plugins repository on GitHub. The skill assists with legal workflows but does not provide legal advice.